**Q: I'm changing a hand-written helper in anthropic-sdk-ruby and it has no `.rbs` file. Which files do I have to keep up to date?**

Update the ones that exist for the code you touch. The Anthropic Ruby SDK has three surfaces: Ruby with YARD docs in `lib/`, Sorbet signatures in `rbi/`, and RBS signatures in `sig/`. The repository's CLAUDE.md notes that not every hand-written helper has all three yet, so for existing code you update whichever are present. A new public helper is held to a stricter rule and should get all three. The two signature formats also differ in documentation: `.rbi` files repeat the YARD prose from `lib/`, while `.rbs` files carry none.